**Looking up models from Rust**

Information about one model, identified by the `model_id` in the path `GET /v1/models/{model_id}`, comes back as `ModelInfo`; the Anthropic Rust SDK call for it is `client.models().retrieve` with `ModelRetrieveParams`. Browsing models without naming one uses `GET /v1/models` and produces a `Page<ModelInfo>`; that call is `client.models().list` with `ModelListParams`.

```rust
// list_params: ModelListParams
client.models().list(list_params).await // Page<ModelInfo>

// retrieve_params: ModelRetrieveParams
client.models().retrieve(retrieve_params).await // ModelInfo
```